**The "SSO sign-in at" column on the Claude Domains page**

The **SSO sign-in at** column on the **Domains** page sets which identity provider (SSO application) a domain signs in through in Claude centralized management. To move a domain to a new identity provider, an admin verifies the domain if needed, selects the pencil icon in that column, clears the current identity provider if there is one, selects the new one, and selects "Save". Sign-in changes for everyone on the domain as soon as the admin saves. Multiple identity providers is in beta for enrolled parent organizations on Enterprise plans and Claude Platform.